`window_ended` is the `status.reason.type` of a Safety Case for which Anthropic got no valid response within 7 calendar days of `created_at`. Such a case has `status.type` set to `closed` in the Safety Cases API, a beta part of the Compliance API. Two other close reasons exist: `responded` means that Anthropic has your response, and `ended_by_anthropic` means that Anthropic ended the case before the 7 days passed. Anthropic can add close reasons, so accept unfamiliar ones.